**Artifact tool size limit**

The Artifact tool in Claude Code had its publishing limit raised in version 2.1.348, released December 15, 2026. It could now publish pages and files of up to 23 MiB. Before that release the ceiling depended on the type of content: 16 MiB for pages and text files, and 15 MiB for other files. The new figure covered pages and files alike.